**`/schedule` depends on cloud sessions**

`/schedule`, the Claude Code CLI command for cloud scheduled tasks (research preview), requires cloud sessions. If your organization's policy disables cloud sessions, the command can't be used, and submitting it gives this answer:

```
Cloud sessions are disabled by your organization's policy
```

Before Claude Code v2.1.268, the same policy produced `Unknown command: /schedule`.